**Is an org plugin on claude.ai all-or-nothing? Only our support group needs this one, and I'd also like a say in what people add on their own.**

It isn't all-or-nothing. When you manage plugins for your organization on claude.ai, on a Team or Enterprise plan, you can set a plugin's availability for everyone or for user groups, so your support group can be handled separately. Availability is the per-plugin setting with values such as **Installed by default** or **Required**. You can also control what members add themselves. Availability is set in **Organization settings > Plugins & skills**, or in **Plugins** if your organization settings list **Policy** as its own page. This route covers members' accounts: chat, Cowork, and Claude Code sessions that sync from the account.